Kiosk screens at a museum answer short visitor questions with Claude Sonnet 5.5, and the pause before text appears makes people walk away. The developer wants the reply to begin at once.

Claude Sonnet 5.5 drops its up-front thinking (reasoning before the answer) when a Messages API request sets `thinking.type` to `"between_tools"`. This is allowed only at `high` effort or lower. In Python:

```python
client = anthropic.Anthropic()

response = client.messages.create(
    model="claude-sonnet-5-5",
    max_tokens=1024,
    thinking={"type": "between_tools"},
    messages=[{"role": "user", "content": "What is a fresco? One sentence."}],
)

for block in response.content:
    if block.type == "text":
        print(block.text)
```

A request without tools, like this one, returns only text. Progress updates can still arrive as thinking blocks under this value, so the `block.type` check matters once tools are added. Lower effort is worth measuring first.